A session thread in Claude Managed Agents is the thread in which each agent of a multiagent session works. A multiagent session is one where the session's agent hands work to other agents. Four operations are available to you on session threads: you can list them, stream them, interrupt them and archive them.